A bank's support team is tuning a Claude-powered FAQ assistant. To save money, the developer cut 500 test questions down to the 60 most informative. His slide puts the old prompt's score on all 500 beside the new prompt's score on the 60, and the new prompt looks worse.

That comparison mixes two different populations. When a Claude eval is trimmed to its top K discriminating cases (those ranked highest for signal), scores on the K and scores on the full set must not appear in the same comparison.

The schedule has two parts. The iteration loop runs on the K cases every round, so candidates are compared on the same 60 questions. The full set runs twice in total: once on the baseline, the starting version, and once on the winner at the end to confirm. The slide should show baseline on 500 against winner on 500.